Omar, a hardware engineer, handed Claude Code a thick component datasheet in PDF form and hit a size error. He resorted to guessing, splitting the document into smaller and smaller files to learn where the ceiling was.

Guessing stopped being necessary with Claude Code 2.1.31, released February 4, 2026. That version improved the PDF and request size error messages so that they showed the actual limits: 100 pages and 20MB.

With those two numbers in the message, Omar can compare them against his datasheet's page count and file size and prepare a version that falls within 100 pages and 20MB. If his errors still leave out the figures, `claude --version` will reveal whether his installation predates 2.1.31.